**Permanently removing one claude.ai chat with cURL**

Removing a single chat from a Claude Enterprise organization takes one HTTP `DELETE` request carrying two headers: `x-api-key`, holding a Compliance Access Key with `delete:compliance_user_data`, and `anthropic-version: 2026-10-21`. Here the shell variable `CHAT_ID` holds a `claude_chat_...` ID:

```bash
curl --fail-with-body -sS -X DELETE \
  "https://api.anthropic.com/v1/compliance/apps/chats/$CHAT_ID" \
  -H "x-api-key: $ANTHROPIC_COMPLIANCE_ACCESS_KEY" \
  -H "anthropic-version: 2026-10-21"
```

Requests that delete files, project documents, or projects differ in nothing but their URL. The call shown cannot be undone and is the Compliance API's Delete chat endpoint.